**I followed Anthropic's "Build an async tool loop" tutorial in Python. The program quit without a test report, and the last line was `Claude stopped early: max_tokens`. Did my background tool break?**

That message points at the request's output limit. The loop prints it and ends when a response's `stop_reason` is neither `tool_use` nor `end_turn`, and it leaves that response out of `messages`. The example's Messages API request sets the limit to 1024:

```python
response = client.messages.create(
    model="claude-opus-5-6",
    max_tokens=1024,
    tools=tools,
    messages=messages,
)
```

Raise `max_tokens` there and run the program again. An exit with a 400 error is a different problem: look up that error's message among the async tool errors.